A backend developer named Owen worries that an error alert delivered twice will start two fixes for the same bug. He also wants to know what each fix is given to work with.

In the Sentry autofix quickstart from anthropics/claude-quickstarts, each Sentry issue gets one Claude Managed Agents session, created with `sessions.create`. The session is set up with five things:

- the repository, mounted as a `github_repository` resource
- the Sentry MCP `mcp_oauth` credential, attached through a vault with `vault_ids`
- a dollar budget
- the kickoff message, placed in `initial_events`
- `metadata.sentry_short_id`, which serves as the dedupe key

The last item answers Owen's worry. The host stores nothing, and the session's metadata says which issue it is for, so webhook retries don't start a second fix.